**Stopping blocked commands from being retried unsandboxed**

A command blocked by the Claude Code sandbox is not necessarily finished. In the default configuration Claude may request a second attempt outside the sandbox, and the usual permission flow handles that request like any other. If you want blocked shell commands to have no such way out, run `/sandbox` in the session, open the **Overrides** tab and enable strict sandbox mode, which removes the retry.